# Decision Guide: Which Browser Should Claude Use in Cowork?

Claude can open websites during Cowork tasks in two ways: through a browser built into the Claude desktop app, or through members' own Chrome by way of Claude in Chrome. On Team and Enterprise plans where **Chat** and **Cowork** are separate options, owners may enable one, both, or neither.

**Use the built-in browser if** browsing inside the desktop app is what members need. Its control is in **Organization settings > Capabilities**. Team plans have it on by default. Enterprise plans have it on by default too, unless you have turned it off. Organizations that have enabled HIPAA should consult *Unified Claude Coverage for HIPAA customers* to see whether it is available.

**Use Claude in Chrome if** Claude should work in the Chrome that members already have. Go to **Organization settings > Capabilities** and find **Browser access**. If that entry isn't shown, select **Claude in Chrome** in the settings menu instead. The setting alone isn't enough, because each member also needs the extension installed. *Claude in Chrome admin controls* explains how to deploy it.

**Enable both if** members need either option, and **neither if** Claude shouldn't open websites in Cowork through these browsers.

## What doesn't separate the two

Safety layers are not a reason to pick one over the other, since both run the same ones: a blocklist for high-risk sites and safety checks on most actions. The checks are automated and can see the latest screenshot. Anthropic can keep a copy of that screenshot in its record of the check, whichever of the two browsers is in use.